A shop owner selling handmade furniture online sees that her reports give nearly all the credit for sales to search ads, and she wonders whether to stop spending on social media and PR. The performance-report skill in Anthropic's Marketing plugin (GitHub repository anthropics/knowledge-work-plugins) warns against optimizing one channel in isolation based on single-touch attribution, meaning a model that gives 100% of the credit for a conversion to one interaction. Each such model tilts the picture. Awareness channels (display, social, PR) will always look bad in last-touch models, which credit only the final interaction before conversion. Conversion channels (search, retargeting) will always look bad in first-touch models, which credit only the first interaction. The skill suggests comparing first-touch and last-touch results to understand which channels drive awareness and which drive conversion.